Minutes that name owners and due dates, show notes divided into chapters, and captions are all things Claude can write from a recording once it has the transcript to read. That transcript comes from a plugin that does the transcription first. In the Claude marketplace, the plugin that supplies it is Scriptivox.